`mcp-client-2025-04-04` appears on no platform's list of required beta headers for Claude's MCP connector, the beta feature that links the Messages API to remote Model Context Protocol (MCP) servers. The header is deprecated. Two others, `mcp-client-2026-11-21` and `mcp-client-2025-11-20`, are listed everywhere the connector is supported: the Claude API, Claude Platform on AWS, Claude Models on Google Cloud (Anthropic managed) and Microsoft Foundry.